"Who changed the checkout service yesterday?" is a one-line question, but a furniture marketplace's engineering helper has used a large part of its context window before reading it. The helper is wired to GitHub, Slack, Sentry, Grafana and Splunk, and the developer is thinking of shortening every description by hand.

A typical multiserver setup of those five can consume about 55k tokens in tool definitions before Claude does any work. Claude Platform's tool search tool typically cuts that by over 85 percent, because only the 3–5 tools needed for a given request get loaded. Both numbers describe typical cases.

The feature is available on Claude 4.5 and later models. The developer includes a search entry such as `tool_search_tool_bm25_20251119` in `tools` and sets `defer_loading: true` on the service tools. Their full definitions remain in the request and stay out of context until discovered.